**Q: I'm on TypeScript with `@anthropic-ai/claude-agent-sdk`. Where does `rewindFiles` actually get called?**

It's called on the object that `query()` returns, from inside the loop over its messages. In the TypeScript Claude Agent SDK, capture the checkpoint when `message.type === "user" && message.uuid`, keep the session ID, then resume with an empty prompt to rewind later:

```typescript
import { query } from "@anthropic-ai/claude-agent-sdk";

const opts = {
  enableFileCheckpointing: true,
  extraArgs: { "replay-user-messages": null }
};
const response = query({ prompt: "Refactor the authentication module", options: opts });

let checkpointId: string | undefined;
let sessionId: string | undefined;

try {
  for await (const message of response) {
    if (message.type === "user" && message.uuid && !checkpointId) {
      checkpointId = message.uuid;
    }
    if ("session_id" in message && !sessionId) {
      sessionId = message.session_id;
    }
  }
} catch (error) {
  console.error(`Session ended with an error: ${error}`);
}

if (checkpointId && sessionId) {
  const rewindQuery = query({ prompt: "", options: { ...opts, resume: sessionId } });
  for await (const msg of rewindQuery) {
    await rewindQuery.rewindFiles(checkpointId);
    break;
  }
}
```

Spreading `opts` keeps file checkpointing enabled on the resumed session.